The time-to-answer limit for MCP elicitation in a Claude chat conversation sets how long the person has to respond to a form or link that a remote MCP server sends during a tool call. On specification version 2026-07-28, servers should plan for 90 seconds. Once the limit passes, Claude withdraws the request, and the server receives either `cancel` or no second call at all. After a `cancel`, the server should return an ordinary result saying the request wasn't answered, so Claude can tell the person.